**Python: continuing a response with both server and client tool calls**

*What's the minimal Python SDK code to continue when a Claude API response has a web fetch call and my own tool call together?*

Build results only for blocks of type `tool_use`, which are the calls your code runs, and leave the Anthropic-run `server_tool_use` call to the API. Here `response` is the first reply, and `client`, `tools` and `messages` are those used for it:

```python
tool_results = [
    {
        "type": "tool_result",
        "tool_use_id": block.id,
        "content": "Linux demo-host",  # your tool's real output
    }
    for block in response.content
    if block.type == "tool_use"
]

if response.stop_reason == "tool_use" and tool_results:
    continuation = client.messages.create(
        model="claude-opus-5-6",
        max_tokens=4096,
        tools=tools,
        messages=[
            *messages,
            {"role": "assistant", "content": response.content},
            {"role": "user", "content": tool_results},
        ],
    )
```

A deferred fetch runs on this request, and its `web_fetch_tool_result` is the first block of `continuation.content`.